While researching a hinge design, a mechanical engineer finds an old patent that looks lapsed. He would like to cross it off the list and move on to tooling.

The `fto-triage` skill in the ip-legal plugin of Anthropic's claude-for-legal repository does not let the triage make that call. If a patent appears expired, abandoned or unenforceable, its recommended next step is that an attorney confirms the in-force status; the triage does not.

The skill does tell Claude to capture the relevant data for each patent. That includes the expiration date, with a check of term adjustments, term extensions and terminal disclaimers, and the maintenance fee status. When fee status is unavailable, Claude is told to write "maintenance fee status not verified from search result — confirm in PAIR before relying on in-force status." The engineer's next move is to bring the patent to an attorney for confirmation.